**Getting a Claude Code plugin agent to trigger reliably**

For reliable triggering, an agent in a Claude Code plugin has `<example>` blocks in its description. That `description` is one of five frontmatter fields, along with `name`, `model`, `color` and `tools`. The YAML frontmatter is paired with a system prompt, and together they make up the agent file. This layout and the description format are taught by agent-development, a skill in Anthropic's plugin-dev toolkit.